**Claude Sonnet 5 has no fixed verbosity**

Claude Sonnet 5 does not default to one standard answer length. It judges how complex the task is and sizes its response to match. A simple lookup usually gets a shorter reply, and open-ended analysis usually gets a longer one. This calibration may not match a product that depends on a particular style or amount of output, and in that case the prompts might need tuning.